`ElicitRequestFormParams`, the form-mode parameters for `elicitation/create` in the Model Context Protocol (MCP) 2026-07-28 specification, can ask the user for several non-sensitive values at once through a form in the client. The example below declares `name`, `email` and `age`. Only `name` and `email` appear in `required`, so `age` is optional, and its schema sets a `minimum` of 18.

```json
{
  "mode": "form",
  "message": "Please provide your contact information",
  "requestedSchema": {
    "type": "object",
    "properties": {
      "name": {"type": "string", "description": "Your full name"},
      "email": {"type": "string", "format": "email", "description": "Your email address"},
      "age": {"type": "number", "minimum": 18, "description": "Your age"}
    },
    "required": ["name", "email"]
  }
}
```